A short-lived JSON Web Token from your identity provider can serve as the app's credential toward `auth.claude.com`, provided its `aud` claim equals the **Expected audience** on the **Client authentication** tab of your app. The token goes in one field, `client_assertion`, and a second field, `client_assertion_type`, accompanies it; the Python examples keep the type `urn:ietf:params:oauth:client-assertion-type:jwt-bearer` in a constant called `JWT_BEARER`. Sign in with Claude, a Beta Service on Claude Platform, calls this credential a client assertion.